Nothing is misconfigured when the organizations offered in Claude Console during Admin API key creation include only linked ones and omit the organization above them. The missing entry is the Claude Enterprise parent organization, which holds identity for everything linked to it, runs no workloads, and is never displayed there. To call the Compliance API, choose between two key types: a Console Admin API key for the Activity Feed, or a Compliance Access Key, made in claude.ai, for full access.